**Fake-warm and honestly cold outreach compared**

A business owner using Anthropic's Small Business plugin may ask for a first email to a prospect about whom nothing specific is known. The Slop Test, a reference file of the plugin's outreach-composer skill, addresses this case, where the draft has no hook: no signal, no connection, nothing specific to mention. Two kinds of email could be written, and the file accepts only one.

| | Fake-warm email | Honest cold email |
|---|---|---|
| Hook | Manufactured | None, and none pretended |
| Length in the file's comparison | 120 words | 40 words |
| Performance, as the Slop Test claims | Outperformed by the cold one | Outperforms the fake-warm one |
| Instruction to Claude | Do not write it | Write it, and tell the owner it is cold |

The 120-word figure matches the ceiling that the Slop Test sets for a cold first-touch message, so the honest version uses a third of the allowance. Beyond performance, the file argues that the honest email does not cost the owner credibility should the prospect ever compare notes.

Telling the owner is part of the instruction. The sample note that the Slop Test gives Claude explains both the kind of message and its length. It begins, "No specific trigger on this one, so it's a straight cold intro," and then describes the draft as shorter on purpose, because "there's nothing to reference and pretending otherwise is worse." An owner reading it learns that the brevity was a deliberate choice and that no hook was invented to fill the gap.